Noticing, investigating, and responding all count against the same 7 calendar days once Anthropic has sent a Safety Case, so a late discovery leaves less time for the rest. An organization can have its own software pick up new cases, read their flagged messages, and submit the answer that the team settles on. The interface for that work is the Safety Cases API, a beta feature that sits inside Anthropic's Compliance API.